**Missing words on screen during an async run**

You adapt the sample Python loop for async tools on the Claude Messages API, and some text that Claude returned never appears in the terminal. Check the type of the block that held it. The loop's printing code selects blocks of type `text` and ignores the rest, so the user sees nothing of text delivered in another form. The omitted text sits in the stored response as a `thinking` block.